`anthropic_compliance_settings` and the `anthropic_models` data source are accepted by the Anthropic Terraform provider on both Claude Platform on AWS and Claude Models on Google Cloud (Anthropic managed). Three more types share that status: `anthropic_beta_skill`, `anthropic_beta_telemetry_destination`, and `anthropic_beta_workspace`. These five come in addition to the other resources that both platforms support, such as `anthropic_workspace`, `anthropic_skill`, and `anthropic_beta_agent`.